**Q: Our records map is finished, so Claude can open all those files now, right?**

Not from the map alone. The map made by the `/where-things-live` skill in Claude for Nonprofits tells Claude where a record is kept. A connector is what lets Claude open the record. In Claude Cowork, go through the tools listed on your map and connect each one wherever a connector is available.

Connected tools also help while you build the map. If you aren't sure where a certain record is kept, say so, and Claude offers to look in your connected tools. You can come back and update the map once you find the record.